**Can I count Claude's routing explanations as "passing" whenever the ticket landed in the correct queue?**

Correct placement is what routing accuracy measures. Explanations get their own criterion, the explainability score, which evaluates how good and how relevant Claude's explanations of its routing decisions are.

The score comes from human raters. Have them read the explanations and grade each one on a scale, for example 1–5, then average the results. On that example scale, the goal is an average of 4 or higher. So a batch of correctly routed tickets still needs people to read and grade the accompanying explanations before you can report this metric.